Per-environment review is the recommended handling for manifests taken from public Zoom samples. The reason given is that some of those manifests hold values at odds with the expected Contact Center embedding configuration. This caution is listed under contradictions and drift signals in the Samples Validation Summary, a reference belonging to the contact-center skill of the partner-built Zoom plugin for Claude in the anthropics/knowledge-work-plugins repository.